The Memory Stores API belongs to the beta section of the Claude API reference on platform.claude.com. Every one of its endpoints begins with the same base path:

```
/v1/memory_stores
```

Three resources live beneath that path. The first is the memory store itself, the second is the memory, and the third is the memory version.